Question answering and text analysis are two of Claude's key capabilities for building interactive, personalized systems, according to the evaluation log of the Claude Cookbook guide "Retrieval augmented generation", published July 2, 2024. Question answering supports chatbots, with customer support bots and educational AI tutors as examples. Text analysis supports personalization, because it involves understanding sentiment and preferences.